**I can open this SharePoint file myself, so permissions aren't the issue. Why would Claude's search still skip it? We're on Enterprise.**

Your own access isn't the only condition on an Enterprise plan. With a work or school account, an organization can block certain Microsoft Purview sensitivity labels in Claude. If the document carries a blocked label, Claude's Microsoft 365 connector can leave it out of search results. The connector also refuses a file with a blocked label, or one whose label can't be determined, even when you can open it in Microsoft 365.

Other causes are worth ruling out too: recently uploaded files may take time to become searchable, and naming the SharePoint site or library in your prompt may surface the file.